**Quick check on the Anthropic Terraform provider: the workspace ID inside `sources.reply_mode.slack_workspace` begins with `slws_`, right?**

Yes. In the `anthropic_beta_claude_tag_slack_workspace` resource, which stands for a Slack workspace the organization has connected, the nested schema `sources.reply_mode.slack_workspace` lists one attribute, `slack_workspace_id`. It is a String holding the workspace's identifier, and its value starts with `slws_`. The attribute is read-only, so it isn't something you assign in your configuration.

Take care not to confuse it with Slack's own workspace identifier, which starts with `T` (for example `T0123ABCD`) and appears on the same resource as `workspace_id` under `sources.reply_mode.slack_grid_channel.slack`.